An event-staffing agency restricts which destinations its Kubernetes workloads can call. Its shift-booking and payroll-lookup tools run as pods in the same namespace as the software that connects them to Claude, and so far no one has had to list them anywhere. Now the company login server must be reachable as well.

These tools are MCP servers behind a Claude Enterprise MCP tunnel installed with the Helm chart. With the chart's egress policy on, a route to the OAuth authorization server isn't enough: the server also has to appear in `networkPolicy.egress.mcpServers`. This is a top-level chart value, so it doesn't go under `gateway.config`.

The agency's list is empty, which means a default rule is allowing all pods in the release's namespace. The first entry ends that rule. The developer adds the shift-booking and payroll-lookup servers in the same change as the authorization server.